Planning a static-image carousel for Instagram, or reworking one, means settling its sequence, writing slide-by-slide copy, choosing a visual system, keeping continuity, delivering a payoff and giving a clear next step. The Claude marketplace plugin Instagram Posts Skills - Automations.app lists one of its 12 skills for this planning and revision work, under the name instagram-carousel-storyboard.